A lab scientist, a data manager or an informatics team may face output files from several laboratory instruments, each in a different form, and need one consistent format. If they would rather not write conversion code from scratch, they are the intended audience for a Claude skill that handles this standardization: the Instrument Data to Allotrope skill, packaged as `instrument-data-to-allotrope`.